**Alternative backoff formulas in the Zoom plugin's RTMS bot example**

Capped, linear and jittered backoff are the three alternative reconnection delays offered by the Real-Time Media Streams (RTMS) bot example of the Zoom plugin in Anthropic's knowledge-work-plugins repository. The capped form limits the exponential delay to 30 seconds, the linear form multiplies the base by the attempt number, and the jittered form adds a random 0–1000 ms to avoid a thundering herd.

```javascript
// Capped
const delay = Math.min(
    config.reconnect_base_delay_ms * Math.pow(2, reconnectionAttempt - 1),
    30000  // Cap at 30s
);

// Linear
const delay = config.reconnect_base_delay_ms * reconnectionAttempt;

// Jittered
const baseDelay = config.reconnect_base_delay_ms * Math.pow(2, reconnectionAttempt - 1);
const jitter = Math.random() * 1000;  // Random 0-1000ms
const delay = baseDelay + jitter;
```